**Order of listed memory stores, and what no match looks like**

Newest first is the order in which the Claude API returns memory stores from the beta List Memory Stores endpoint, `GET /v1/memory_stores`, so the newest store on a page is its first entry. A request whose filters match nothing yields an empty array. In both cases the place to look is the response's `data` field, whose entries have the type `BetaManagedAgentsMemoryStore`.